Azure AI Foundry authentication for the Claude Office add-in comes in two forms, and they differ on Azure admin consent. The key-based form, which uses the resource's API key, needs no admin consent unless the organization also opts into per-user config. The keyless form, in which users sign in with their own Entra identities, always needs admin consent on the Cognitive Services permission. In the `claude-for-msft-365-install` setup wizard, that consent is Step 2.